Restaurant owners connect their reservations system to a menu-planning agent once through an OAuth sign-in. Weeks later some connections go dead, and the developer hears about it only from support emails. He would like to show a "please reconnect" banner before the owner complains.

The signal he needs is the `vault_credential.refresh_failed` webhook in Claude Managed Agents (beta, header `managed-agents-2026-04-01`). Each connection is stored in a vault as a credential of type `mcp_oauth`, and the event fires when such a credential cannot be refreshed. There are two causes: the refresh token is invalid, or the OAuth server returned an irrecoverable error.

He adds `vault_credential.refresh_failed` to his endpoint's event types, because an endpoint receives only the events it subscribes to. The delivery holds the event `type` and `id`, so his handler fetches the credential with a `GET` call and raises the banner for the matching restaurant.